**Q: Sample size and method behind Anthropic's AI Fluency Index?**

The February 2026 report studied 9,830 anonymized Claude.ai conversations from a 7-day window in January 2026. Each one included several back-and-forths with Claude, and Anthropic analyzed them with its privacy-preserving analysis tool.

For every conversation, the researchers recorded the presence or absence of 11 directly observable AI fluency behaviors, such as clarifying a goal or questioning Claude's reasoning. A single conversation could show evidence of several behaviors.

To assess reliability, they checked whether the results were consistent across each day of the week and across the different languages in the sample. Both checks found consistent results.